Before a budget meeting, department head Ingrid wants to know what a pay report from Claude will contain so she can plan her agenda around it. The `/comp-analysis` skill in Anthropic's HR plugin has an output template with three parts.

First comes a Market Benchmarks table, followed by a sources line naming web research, compensation data tools or user-provided data. Second is a Band Analysis table, included only if data is provided:

```markdown
| Employee | Current Base | Band Min | Band Mid | Band Max | Position |
|---|---|---|---|---|---|
| [Name] | $[X] | $[X] | $[X] | $[X] | [Below/At/Above] |
```

Last is a Recommendations section covering specific compensation recommendations, equity considerations and retention risks if applicable. If Ingrid wants the per-employee table for her meeting, her team's data has to be provided.